**Manual** mode sessions in the Claude tab of Claude Desktop 19.39161.1 or later ask the inference provider to review Claude's shell commands and the sub-agents that Claude starts. On a deployment that uses Claude Models on Google Cloud (Anthropic managed), that service is the provider being asked. The review happens even where `autoModeEnabled` is `false`. It covers the runs of a scheduled task and chats where advanced file analysis is on. Claude Desktop has no setting that turns it off.